Ingrid locked her research lab's workstations to a single organization and considered the job finished. A week later, a new analyst who had never logged in was running Claude Code against a cloud provider without any of the lab's Enterprise Admin Console settings.

The key she deployed was the Claude Code managed setting `forceLoginOrgUUID`. It makes a computer follow the organization's console and refuse other organizations, but alone it doesn't require anyone to sign in. A developer who never signed in, or who signed out with `claude auth logout`, can still start a session on a cloud provider. Closing that gap takes `enforceAnthropicSignIn`, which lets a cloud provider or gateway session start only for a signed-in developer. Ingrid must leave that key off computers that also run Claude Desktop on the organization's provider.